Delete Service Account Workspace Member (`DELETE /v1/organizations/workspaces/{workspace_id}/service_accounts/{service_account_id}`), a beta organization endpoint of the Claude API, accepts two optional headers. `anthropic-version` holds a string, for example `2026-10-21`. `anthropic-beta` holds an array of AnthropicBeta values. Their being optional does not extend to authentication: the request still needs an OAuth access token with the `org:admin` scope, and an Admin API key is not accepted.